A game studio's assistant bakes lighting in the background while Claude edits config files. A designer sends a casual question during those edits, the app forwards it immediately, and no reply shows up.

This is a known pattern with async tools on the Claude API, on models that support them. Anthropic recommends an instruction telling Claude to reply to the user, and it is appended to the answer to a `wait` call, the call Claude makes to wait for a slow result. When the message arrives while Claude is calling other tools, there is no wait call to answer. The instruction has no place to go, and Claude's reply often doesn't reach the application.

If the message can wait, the app should keep it until Claude calls only `wait` or ends its turn. Claude's text before a `wait` call also doesn't always arrive as a `text` block.